**Q: My one-skill test plugin worked, but the real one needs hooks, an MCP server and several skills. Can Claude help me build that instead of me writing every file by hand?**

Anthropic publishes a plugin for this. Install `plugin-dev` from the `claude-plugins-official` marketplace. It adds skills and agents to Claude Code for writing plugin components such as skills, hooks, and MCP servers, and for validating the finished plugin.

After installing it, run `/plugin-dev:create-plugin` followed by a description of the plugin you want:

```text
/plugin-dev:create-plugin a code review plugin with two skills, a hook, and an MCP server
```

Claude then walks you through designing, creating, and validating it, which suits a larger plugin like yours.